**Q: My SSE handler for the Claude API reads `delta.usage` on the `message_delta` event and finds nothing, though `delta.stop_reason` works. What am I missing?**

The two fields sit at different levels. In the raw Server-Sent Events (SSE) stream, `message_delta` holds `stop_reason` inside `delta`, while `usage` is a top-level key of the event's JSON, next to `delta`:

```
event: message_delta
data: {"type":"message_delta","delta":{"stop_reason":"end_turn"},"usage":{"output_tokens":12}}
```

After parsing the `data:` line, read `delta.stop_reason` for the reason the message ended, which is `end_turn` in this example. Read `usage.output_tokens` from the root of the object for the output token count, which is 12 here. Changing `delta.usage` to `usage` fixes your handler.